**Q: Claude Tag insists our Slack workspace hasn't granted a permission, but I checked Slack's Manage apps page and the permission is listed right there for Claude. So it's already approved and the error is wrong, surely?**

The error can still be right. Slack's **Manage apps** page lists the permissions that the Claude app requests, not the ones your workspace has granted, so seeing the missing permission there doesn't mean it's approved. The grant happens on Slack's consent screen. To reach it, a Slack workspace admin opens Claude for Slack (https://claude.com/claude-for-slack) and clicks **Add to Slack**, without uninstalling the app first. The screen lists each permission being added. After approving it, run `@Claude connect` again; a reply containing a pairing code shows that the reinstall worked.